Given two Python functions, `get_weather` and `calculate_sum`, already decorated with `@beta_tool`, the remaining step is to let Claude use them. List the functions themselves in `tools`, then iterate to receive the messages one at a time. In the Anthropic Python SDK, the method that builds this iterable beta tool runner is `client.beta.messages.tool_runner`, where `client` is an `Anthropic()` instance.

```python
runner = client.beta.messages.tool_runner(
    model="claude-opus-5-6",
    max_tokens=1024,
    tools=[get_weather, calculate_sum],
    messages=[
        {
            "role": "user",
            "content": "What's the weather like in Paris? Also, what's 15 + 27?",
        }
    ],
)
for message in runner:
    print(message)
```